**Q: Our Claude coding agent takes lots of back-and-forth to finish a ticket. Could a stronger model actually get there sooner?**

It can. A more capable Claude model sometimes completes a task in fewer turns, and dropping turns may cut the total time even though smaller models usually have a shorter time to first token and higher output speed. For that reason, draw latency candidates from the current model lineup in both directions: above the model you run today as well as below it. "Sometimes" matters here, so confirm it on your eval in seconds per completed task.

The larger model comes at a price. Calculate the extra cost per task and count it against your cost limit when deciding whether the saved seconds are affordable.